An event-ticketing startup plans to let venue staff log in with their Claude accounts, and the lead engineer wants to remove the existing login system before the busiest sales weekend of the year. She asks how stable the underlying service is.

The feature involved, Signing in with Claude, runs on Claude Platform OAuth, which is a Beta Service. That means it is prerelease software, provided under the developer's agreement with Anthropic, such as the Commercial Terms of Service, and under the Service Specific Terms. Its endpoints, parameters, and behavior can change during the beta, and it might not be suitable for production use. The engineer should weigh that status before relying on it for a critical weekend, and should expect that integration code may need updates while the beta lasts.